A data engineer is about to add tool lookup to her Claude-based analytics assistant. She has two questions before starting: where the lookup code lives, and what decides which tools are returned for a request such as checking next week's weather.

The Claude Cookbook recipe "Tool search with embeddings" answers both. Its tool search is implemented client-side, so she writes it in her own Python application alongside the `anthropic` client. It uses semantic embeddings to discover relevant tools dynamically, based on task context. Claude, here `claude-sonnet-5-5`, receives a single `tool_search` tool that returns relevant capabilities on demand. The recipe loads the embedding model in the same notebook as the Claude client:

```python
import anthropic
from sentence_transformers import SentenceTransformer

claude_client = anthropic.Anthropic()
embedding_model = SentenceTransformer("sentence-transformers/all-MiniLM-L6-v2")
```